Close results in a Claude Platform eval deserve a look at who did the grading. An LLM judge related to one of the tested models, by belonging to the same family, leans toward responses resembling what it would write. A small jury or a judge from another family is worth considering in such narrow comparisons, and reusing the very model under test as judge is to be avoided. The name for this bias is self-preference.